**The experiment in my Claude Code background session was a dead end. `claude rm` complains about unpushed commits, and I don't want to push junk just to delete it. Can I throw it away?**

Yes, if the refusal message offers to discard the commits. Before you accept, make sure you don't need the worktree, the commits or any uncommitted changes in it.

Then take the step the message gives. In agent view, that is pressing `Ctrl+X` twice on the session's row. From the shell, it is the command that `claude rm` printed, which has this shape:

```text
claude rm <id> --discard-unpushed <commit>@<worktree-id>
```

Should Claude Code refuse again, follow the new message. Versions before v2.1.260 had no discard route.